The marketing team used Claude in its Slack channel all week, yet the billed amount that department head Mei sees for the channel is $0.00. She wants to know what the work would have cost so that she can budget for next quarter.

The Claude Tag analytics page at `claude.ai/analytics/claude-tag`, which reports spend for Claude in Slack, has the answer. When the period Mei picks falls within the current month, the **Spend by channel** table shows two columns, **Billed** and **List price**. Usage covered by a promotional credit shows as $0.00 under **Billed** and at its list price under **List price**.

If a promotional credit covered her team's week, that explains the zero, and **List price** holds the figure she needs. She should choose a period inside the current month to get both columns. Opening the page requires permission to view the organization's Analytics dashboard.